Someone on a Max or Ultra plan who reaches a plan limit in Claude, Claude Code, or Claude Cowork might expect the API credits that come with the plan each month to cover the extra use. They do not. Continuing past an included limit relies on usage credits, the pay-as-you-go option for paid Claude plans, and the monthly API credits included with Max and Ultra don't apply to them.